**Q: I usually configure things fast and fix mistakes afterward. Any reason that approach fails with EFS on Claude Platform on AWS?**

Yes: parts of an Enterprise Frontier Safeguards (EFS) setup can't be fixed afterward, so plan first. Two examples matter most. A customer-managed key (your own encryption key) is permanent once you attach it to a workspace. The **AWS region** of the workspace is also fixed, and you can't change it later. Settle both questions, whether to use your own key and which region the workspace gets, before anyone starts clicking. For the region, Anthropic recommends `us-east-2` to avoid network transfer costs, though it isn't required. EFS is currently a beta feature.